**Allowlist entry not matching a dated model ID on Agent Platform. Do I need the `@` part?**

Yes. On Google Cloud's Agent Platform, the model ID that Claude Code requests can carry a date after an `@` sign. When it does, the entry in your `availableModels` allowlist has to include that date.

Take the ID `claude-sonnet-4-5@20250929`. An entry of `claude-sonnet-4-5` on its own doesn't match it, and changing `availableModelsMatch` won't help, because the undated entry fails under either of its settings. The entry must include `@20250929`.

That ID only illustrates the rule. Sonnet 4.5 has retired on Agent Platform and requests to it fail there, so replace it in your allowlist with a newer model, keeping the date if the requested ID carries one.